**Q: I read through the table of descriptor ranges for marketed and clinical proteins on the Binder Gauntlet back-tests page. My understanding is that it's the yardstick the skill holds my designs up against. Is that the idea?**

Yes. Section 2 of binder-gauntlet/backtests.md, in Anthropic's anthropics/life-sciences repository, is the reference half of Part B of the `binder-gauntlet` skill, which is called "developability profile". It gives computed descriptor ranges, such as isoelectric point and net charge, for a public panel of 24 small proteins, 16 of them marketed or clinical. The skill reports a design's own numbers against those ranges, as the skill's Principle 4 asks. The page treats a value outside a range as "a prompt to look, not a verdict".